**Enterprise-Managed Authorization for Claude Connectors**

Enterprise-managed authorization is a Claude feature that provides central authorization for MCP connectors, the connectors that Claude users reach services such as Notion or Slack through. Anthropic announced in the Claude changelog that the feature had left beta and become generally available.

The feature changes where connector access is managed. Admins provision MCP connectors through their organization's identity provider, the system that handles employee logins. Because of this arrangement, IT controls connector access in a system it already runs. Okta is the first identity provider supported; the changelog describes support as "starting with Okta."

For the people who use Claude, the result is that connector access arrives automatically on their first login. The provisioning that an admin set up in the identity provider determines that access.

Anthropic lists the feature under the IT and admins department, and it is offered on two account types: Team and Enterprise. An organization on either of those account types that runs Okta therefore fits the conditions that the changelog entry names for enterprise-managed authorization at general availability.